When `drawImage` or `drawWebView` fails early in a Zoom App that draws a virtual camera overlay, timing may be the cause: the call can arrive before CEF has finished initializing. Retrying with exponential backoff, where the wait grows after each failed attempt, is the fix given by the zoom-apps-sdk skill in the partner-built Zoom plugin. The skill names this problem the Camera Mode CEF race condition, since camera mode relies on CEF.